**Do I have to paste all my agent JSON into the Claude Code command line?**

*My agent definitions make the `--agents` argument unreadable. As far as I know, the flag only takes inline JSON.*

That limit changed in Claude Code 2.1.281 (September 23, 2026). The release improved the `--agents` flag so that it accepted the path to a JSON file as well as inline JSON. The file-path form comes with a condition: it is for runs that use `-p`.

```bash
claude -p --agents ./agents.json "Review the latest changes"
```

Inline JSON remained valid, so existing commands did not need rewriting. The same update also allowed an agent whose `prompt` is empty. Run `claude --version` to confirm that you have 2.1.281 or later before you move the definitions into a file.